The daily spend limit for risk detection on a self-hosted Claude Managed Agents server resets at 12:00 AM UTC. Reaching it makes the page say "Risk detection limit reached", and the page can also show **Couldn't check any sessions**. After the reset, click **Run check** or wait for the daily check. An administrator can select fewer agents to stay under the limit.